Each kind of linked cloud account covers a fixed number of Claude platforms. A linked cloud account is an AWS account, Google Cloud project, or Azure subscription that an organization has proved to Anthropic it administers, so that its approved programs can apply there. The AWS account link covers two platforms, the Google Cloud project link covers two as well, and the Azure subscription link covers one. Added together, the three clouds account for five platforms.